# Troubleshooting MCP elicitation (2026-07-28 specification)

Elicitation is how a Model Context Protocol (MCP) server requests user input through the client, using form mode (structured answers) or URL mode (an external URL).

**The client handles URL mode, but servers never send URL requests.**
Check the declared capability. For backwards compatibility, `"elicitation": {}` is read as `{ "form": {} }`, which is form mode only, and servers MUST NOT send a mode that the client does not support. List each supported mode; at least one is mandatory for any client that declares the capability.

```json
{
  "_meta": {
    "io.modelcontextprotocol/clientCapabilities": {
      "elicitation": { "form": {}, "url": {} }
    }
  }
}
```

**The capability appears only on the first request.**
One declaration is not enough. A supporting client MUST include `elicitation` in `_meta.io.modelcontextprotocol/clientCapabilities` on each request.

**The client rejects an `elicitation/create` request with no `mode`.**
The fault is in the client. Servers MAY omit `mode` for form requests, and clients MUST treat its absence as form mode. The exception covers form mode only, so a URL request needs `mode` set to `url`. The human-readable `message` explaining the interaction is required in every request.

**A titled multi-select list was written with `oneOf`.**
In a form schema, `oneOf` belongs to titled single-select enums. A multi-select enum has `"type": "array"` and lists titled options under `items.anyOf`. Without titles it uses `"items": {"type": "string", "enum": [...]}`. It can set `minItems` and `maxItems`, and its `default` is an array.

```json
{
  "type": "array",
  "minItems": 1,
  "maxItems": 2,
  "items": {
    "anyOf": [
      { "const": "#FF0000", "title": "Red" },
      { "const": "#00FF00", "title": "Green" }
    ]
  },
  "default": ["#FF0000"]
}
```